When a Claude subscriber's cancellation or downgrade takes effect, any offer to restore usage that they were saving becomes unavailable on the Free plan or the lower plan. Going back to the earlier plan, or to a higher one, ahead of the offer's expiry may not recover it, since Anthropic can't guarantee its return. If the offer does show up in Settings > Usage, it is usable. These rules govern limit resets, which eligible plans receive occasionally.